**A `role: "system"` message for mandatory tool calls**

A `role: "system"` message placed mid-conversation is where a Claude Fable 5.2 application puts the instruction for a tool call it requires. Forced `tool_choice` returns a 400 error on this model, so the setting stays `{type: "auto"}`. Append the message after the latest `user` turn; in it, name the tool, state that the call is required for this turn, and tell Claude to open its response with that call. Use this only on platforms that support mid-conversation system messages.